**Q: Porting a Claude Tag API integration from raw JSON to the Java, PHP, Go and C# SDKs. What are the Slack channel and workspace ID fields called?**

The Claude Tag API (beta, Claude Enterprise organizations only) names them `slack_channel_id` and `slack_workspace_id`, and these SDKs recase them:

| SDK | Channel | Workspace |
| --- | --- | --- |
| Java | `slackChannelId` | `slackWorkspaceId` |
| PHP | `slackChannelID` | `slackWorkspaceID` |
| C# and Go | `SlackChannelID` | `SlackWorkspaceID` |

Java and PHP differ only in the ending: `Id` versus `ID`. C# and Go capitalize the first letter too. The meaning is unchanged by the spelling: Slack's own ID in a query parameter, and the API-issued `id` in a request body or response.